**Where to find technical details on the BioRender integration for Claude**

*I've got BioRender connected to Claude, but I want deeper specifics on access and how the integration works. Who publishes that?*

BioRender does. Further information on accessing the integration, along with its technical details, is in BioRender's MCP Server Documentation. Go there for questions beyond the basics, which are these: the integration searches BioRender's scientific template library, finds your own and shared BioRender files, and drafts new figures. It is open to all BioRender users with an active account who authenticate with their BioRender credentials, though some workplaces need an admin to turn BioRender on first. On Claude's side, the integration relies on remote connectors.